**How the Terraform provider classifies an organization-scoped key**

An organization-scoped key is a personal key or service account key whose scope is the organization, not a single workspace. The Anthropic Terraform provider classifies it according to the provider block. Without `workspace_id`, the key counts as an organization-level credential. Once the block sets `workspace_id`, that classification no longer applies, and the key can also manage the organization resources that accept it.